# Recall cards: CMEK on Claude Platform on AWS

These cards cover customer-managed encryption keys (CMEK), where an AWS KMS key in your AWS account is attached to a workspace on Claude Platform on AWS. Cover each answer and test yourself.

**Card 1.** Which action lets your IAM principal sign in to the Claude Console?
*`aws-external-anthropic:AssumeConsole`.*

**Card 2.** Which actions add a key, and which view keys?
*`aws-external-anthropic:RegisterKey` adds one. Viewing takes `aws-external-anthropic:ListKeys` and `aws-external-anthropic:GetKey`.*

**Card 3.** Is `aws-external-anthropic:UpdateWorkspace` enough to attach a key?
*No. Either that action or `aws-external-anthropic:CreateWorkspace` is required, along with KMS permissions on the key.*

**Card 4.** Anthropic's sample key policy contains `<COMPARTMENT_UUID>`. Name two places to find the value.
*It is the workspace's compartment ID. One place is the Claude Console's Data retention page, under Encryption key, once the workspace is selected in the top dropdown. The other is the `compartment_id` field returned by the Get Workspace endpoint.*

**Card 5.** What does the sample policy's `StringEquals` list of compartment IDs do?
*It limits encryption and decryption to the listed workspaces.*

**Card 6.** How do you let every workspace in the AWS account use the key?
*Delete the `StringEquals` entry and keep the `ArnLike` entry.*

**Card 7.** A key is attached to workspace A, and you are editing its policy to list workspace B. What happens to A's entry?
*It stays. Each list, whether of compartment IDs or workspace ARNs, includes every workspace the key is already attached to.*

**Card 8.** May the key policy restrict calls by IP address?
*No. Don't use IP-based restrictions in it.*